**No "Connect" button in the MCP Inspector**

The video I watched says to click "Connect" on the left side, but my inspector page has no such button. I started it with `mcp dev mcp_server.py` from the Python MCP SDK. Did I break something?

**Answer:** Nothing is broken; the video shows an older interface. The "Connect" button on the left side belongs to version 1 of the MCP Inspector, where clicking it started your MCP server. The `mcp dev` command now launches version 2 (which needs Node.js 22.19 or later), and there the control is a switch. Find the card for your server and turn its switch on, which does the job that "Connect" used to do.